Priya, a sales engineer, is working through the guided demo in Anthropic's Agent SDK workshop, a Python agent built on the Claude Agent SDK that writes company briefings. With tools on, one agent does all the searching and all the writing. She wants a second set of eyes on the figures before she reads them.

Stage 2 of the demo adds sub-agents, which are worker agents that the main agent hands jobs to. She edits `config.py`, leaving the first switch on:

```python
ENABLE_TOOLS = True
ENABLE_SUBAGENTS = True
```

She then runs `./workshop demo` again from the repo root. The console now shows `Task` tool calls. The main agent, running `claude-sonnet-4-6`, coordinates instead of searching: a `researcher` sub-agent does the digging, and a `fact_checker` sub-agent verifies key claims before they land in the briefing.